A manufacturer's lawyer is buying a plant and its product range from a seller that plans to wind up soon after closing. She worries about inheriting old claims. On successor liability, the diligence-issue-extraction skill in Anthropic's claude-for-legal corporate-legal plugin tells Claude to flag five things:

- pending or threatened tort and products-liability claims;
- environmental matters and cleanup obligations;
- bulk-sale or fraudulent-transfer exposure, asking whether the seller is retaining enough assets to pay its remaining creditors;
- the seller's post-closing dissolution plan, because if the seller dissolves, plaintiffs chase the buyer;
- whether the purchase agreement has an assumed/excluded-liabilities schedule that actually covers the known exposures.

The seller's plan to wind up falls under the fourth item, so the skill directs Claude to flag it.